`actuals_confidence` is a required column on `operation_actuals` in the claude-for-manufacturing consolidated dataset, with the values `recorded` and `probable_standard`. The second is the backflush check, since many ERPs close an operation by posting its standard rather than the time it took. Either of two tests, both run in code, sets it. First, actual run hours divided by quantity matches the routing's run standard for that part and operation within 1%, using a unit conversion done only for this comparison, shown, and never written back. Second, two or more work orders for the same part and operation agree on run hours per unit within about 1%.